**The session tool runner in the Anthropic Python SDK: scope of work**

"Session tool runner" is the name for the object returned by `client.beta.sessions.events.tool_runner(...)`, part of the SDK's beta support for Claude Managed Agents. Given a session ID and a list of Python tool functions, it executes each custom tool call that has been allowed, posts the result back to the session, and reconnects on its own.

```python
runner = client.beta.sessions.events.tool_runner(session.id, tools=[run_tests], max_idle=None)
```

In this line, `client` is an `AsyncAnthropic` instance and `run_tests` implements one of the agent's custom tools. Install the latest SDK before relying on the runner, because an older runner can execute a call that was denied.